**Switching to a different encryption key for retained Claude data**

When the encryption key that a platform's end customers share in a region has to change, the platform makes a new key and saves it. Saving follows the pattern used for a new storage bucket, which a platform saves after signing in as an admin. This is how a key is replaced in Enterprise Frontier Safeguards (EFS), the beta feature that stores retained prompts and responses in a Cloud Storage bucket on Claude Models on Google Cloud (Google managed). The previous key stays functional until expiry.